Many reactions on a Slack post in a large channel, many views on a Google Drive doc written by a critical team member, many responses or much relevant content in an email, and an important one-off calendar meeting like a product review: these are the signals Claude is directed to look for when gathering material on a team's work. The direction, which applies whenever such tools are available, comes from the guide to 3P (Progress, Plans, Problems) updates in the internal-comms skill of anthropics/skills.